A developer advocate preparing a live demo wants the audience to see a context gauge move from calm to stormy in a few minutes, and she wonders which model the published screenshots used. For Token Weather, the Claude Code mod in anthropics/claude-code-playground that shows context-window use as a weather forecast, the test runs and screenshots used Claude Haiku 4.5. The README gives the reason: that model's 200k window shows the forecast change within a few turns. On a 1M-token window, by contrast, ordinary work stays at ☀ Clear for a long time.

The mod was built with Claude in Claude Code. Claude Haiku 4.5 was the model in the test sessions, and the mod itself doesn't call any model.